A bioinformatician called Anjali has an aging laptop that struggles with her analyses, and her colleague Pieter has the opposite concern: he wants his jobs on the institute's cluster. Both used the Claude Science desktop app, which ran code on your computer or a Linux server, plus any remote compute you had connected.

Claude Science in Claude, which replaced that closed app, suits both of them. By default it runs code in the cloud, so Anjali's laptop doesn't have to do the computation. It can also run code on your own computer, server, lab machine, or cluster, which is what Pieter needs. Anjali can stay with the default, while Pieter connects his cluster to Claude so that his code runs there.